Text printed by a shell profile can land on stdout ahead of a Claude Code hook's JSON, which makes Claude Code ignore that JSON unless the hook is async. The fix is to let profile messages print only in interactive shells, since hooks run in non-interactive ones. In `~/.bashrc` or `~/.zshrc`, guard each `echo`:

```bash
if [[ $- == *i* ]]; then
  echo "Shell ready"
fi
```

The guard works by matching `i`, the interactive flag, within `$-`, the variable that contains the shell flags.